# How to install Claude Code with npm

Claude Code, Anthropic's terminal coding tool, is available as the global npm package `@anthropic-ai/claude-code`. A few checks before installing prevent most problems.

**1. Check the npm version.**

```bash
npm --version
```

When the output starts with `12`, stop here. The ordinary install command below is not the right route for that npm release, and the "Fix an npm 12 install" instructions in the Claude Code docs replace it.

**2. Check Node.js.** The package requires Node.js 18 or later. With an older Node.js, npm's default behavior is to print an `EBADENGINE` warning and finish installing anyway, so a completed install does not prove that the requirement was met.

**3. Check the platform.** npm installs are supported on eight platforms:

- macOS: `darwin-arm64`, `darwin-x64`
- Linux: `linux-x64`, `linux-arm64`, `linux-x64-musl`, `linux-arm64-musl`
- Windows: `win32-x64`, `win32-arm64`

The binary for your platform is delivered as an optional dependency, so your package manager has to allow optional dependencies.

**4. Install as your own user.**

```bash
npm install -g @anthropic-ai/claude-code@latest
```

Do not put `sudo` in front of this command. Running `sudo npm install -g` can lead to permission issues and security risks. It also breaks automatic updates: Claude Code calls npm without `sudo` when it updates itself, so an installation that needs `sudo` cannot be updated that way. If the command fails with a permission error, fix the permissions rather than reaching for `sudo`.